**Runbook: refreshing internal Claude tooling after the September 30 and October 1, 2026 releases**

Use this runbook for scripts that manage a Claude organization through the Admin API and catalog models through the Models API.

**1. Update the client.** The Admin API methods left beta on September 30, 2026, in these releases:

| Client | Version |
|---|---|
| Python SDK | 1.10.0 |
| TypeScript SDK | 0.130.0 |
| C# SDK | 12.52.0 |
| Go SDK | 1.77.0 |
| Java SDK | 2.67.0 |
| PHP SDK | 0.53.0 |
| Ruby SDK | 1.75.0 |
| `ant` CLI | 1.37.0 |

**2. Rename the calls.** Move `client.beta.organization` to `client.organization` and `ant beta:organization` to `ant organization`. The move covered organization info, members, invites, workspaces, API keys, rate limits, service accounts, workload identity federation, customer-managed encryption keys, and compliance settings. Those releases kept the beta paths, so the rename can happen gradually.

**3. Drop ID parsing.** On October 1, 2026, `GET /v1/models` and `GET /v1/models/{model_id}` gained `line`, the model line of each model. This Python helper groups model objects already parsed into dictionaries:

```python
def group_by_line(models):
    groups = {}
    for model in models:
        groups.setdefault(model["line"], []).append(model)
    return groups
```

Claude Opus 4.5 and Claude Opus 4.6 land together under `opus`. Models with no line report `null`, which becomes the `None` key.

**4. Search for the deprecated model.** Look for `claude-sonnet-4-5-20250929` in configuration. Claude Sonnet 4.5 was deprecated on September 30, 2026, with Claude API retirement scheduled for November 30, 2026, and Anthropic recommended Claude Sonnet 5.5.